The Nevis MCP connector, listed in the Claude marketplace for working with the Nevis wealth management platform from Claude, includes five task tools:

```
nevis_create_task
nevis_get_task
nevis_list_tasks
nevis_update_task
nevis_delete_task
```

Their names cover creating, getting, listing, updating and deleting tasks. With the connector connected and an active Nevis account, a user can ask Claude to review and update tasks within the conversation.